**I handle QA for a Claude support chatbot that hasn't been built yet. How do I know what my test cases should cover?**

Ask the team to break the ideal customer interaction into every task Claude should be able to perform, and do it before building starts. One support chat bundles several different tasks, from question answering to information retrieval to taking action on requests. A full task list lets you prompt and evaluate Claude for each one, and it shows the range of interactions your test cases must account for. Some teams find it helpful to draw an interaction flowchart of the conversation's possible inflection points, where the path changes depending on what the user requests.